**The Authentication events tab stays empty, yet my Idira SWA workload gets Claude responses all day. Is the Console lagging?**

Suspect the credential. When Claude replies and the Claude Console's **Authentication events** tab shows no exchange, the Anthropic SDK authenticated with something other than Workload Identity Federation. In a working Idira Secure Workload Access (SWA) setup, the SDK exchanges a JWT-SVID, the short-lived identity token that SWA issues, for an Anthropic access token, and the tab records it.

Remove both competing variables from the workload's environment, then run the call again:

```bash
unset ANTHROPIC_API_KEY ANTHROPIC_AUTH_TOKEN
```

Clear the pair, not only the API key. The setup is confirmed once Claude replies and the tab also shows a successful exchange.